**Sharing an internal app with outside guests**

Giving people outside a company access to only what they should see is one sharing option for internal apps made with Claude and Millentic; sharing with the company's own team is the other. These apps work from live company data, match the company's brand, and may contain forms or set off automations. Millentic calls them Interfaces, and Claude builds them by way of the Millentic connector.